**Narrowing down a failed tool call, hop by hop, in an MCP tunnel**

**Symptom:** a request meant for an MCP server in your private network never arrives. The server is published through an MCP tunnel on Claude Platform (research preview, access by request), and it is unclear which part to inspect.

**Approach:** follow the route that a healthy request takes and confirm each hop.

1. **Your network to the tunnel edge.** Nothing can be delivered until cloudflared, the tunnel connector, has dialed out to Cloudflare's edge servers. Confirm that egress is allowed to `198.41.192.0/19` and `2606:4700:a0::/44` on port 7844, over TCP and UDP. Adding an inbound rule will not help, because requests ride the connection that cloudflared opened from inside.
2. **Anthropic to the edge.** Anthropic's back end sends the MCP request to the edge over outer mTLS. Anthropic provisions and controls the tunnel, and Cloudflare operates the network beneath it, so this hop lies outside your network.
3. **cloudflared to the proxy.** The edge passes the request down the open connection, and cloudflared hands it to the proxy, Anthropic's routing component, on `localhost:8080`. Confirm that the proxy is running there.
4. **The proxy to the upstream.** An upstream is an MCP server in your network that the proxy routes to. The proxy terminates inner TLS (the encryption layer that runs from Anthropic's back end to the proxy), validates that the upstream IP is within an allowed range, and picks the upstream by hostname. Since every upstream is one subdomain under your tunnel domain, compare the requested hostname with the subdomain for that server. Then compare the server's IP with the allowed range.

The response retraces these hops in reverse order.